**`limits.max_event_read_bytes`**

On a self-hosted Claude Managed Agents server, `limits.max_event_read_bytes` sets the most bytes of one thread's events that the server reads into memory. Its environment variable is `CMA_LIMITS__MAX_EVENT_READ_BYTES`. If a turn reads a thread larger than the limit, the session ends. The default value is `0`, which means that the limit is based on memory: the server derives it from the container's memory limit. To see the value in effect, look for the `event read limit` line in the startup log.